A stream's `anthropic.messages.create` span sits beside, rather than above, any span that your code starts while reading that stream. In OpenTelemetry terms, the Anthropic SDK's span and your spans are siblings, and yours are not its children. Grouping them with the request takes one extra span of your own. Start it before the SDK call and keep it around the loop that reads the stream, so that it covers both the call and the read loop.